**Q: I'm often mid-task when Claude's five-hour limit cuts me off. Can I keep working without changing plans?**

Yes, with usage credits. When they're enabled, reaching your session limit (the five-hour one) or your weekly limit doesn't halt you: the work continues on usage credits instead of stopping.

Usage credits can be purchased on paid plans, including Pro, Max, Ultra, Team, and seat-based Enterprise plans. A usage-based Enterprise plan works differently, since usage there is based on consumption. Without credits enabled, your choices at the limit are to wait for the reset or upgrade your plan.